**An application-level retry loop for async tools**

A retry loop around the Anthropic SDK is normally advised against, but async tools on the Claude Messages API are an exception. When slow tool work has to outlast the SDK's own retries, catch overload and connection errors. Then send the request again while calls are running, with a delay between attempts and a limit on them. The exception is justified because it keeps the running work alive: in the reference Python loop, a request that finally fails ends the loop and stops that work.